**I made a new service account for Workload Identity Federation on Claude Platform. Can its federated tokens act in every workspace in my organization straight away?**

They can't. A service account, the non-human identity that a federated token acts as, has to be a member of a workspace before federated tokens can act there.

One membership comes automatically: each service account implicitly belongs to your organization's default workspace, so you don't have to add it to that one. Any other workspace needs an explicit membership. You manage those through the Admin API at `/v1/organizations/service_accounts/{service_account_id}/workspaces`, using an OAuth bearer token with the `org:admin` scope. If your workload is meant to run in a non-default workspace, add the service account to that workspace first.